**Telling whether a waiting tunnel client hit the limit**

Being refused by a full MCP tunnel in Claude Enterprise leaves the tunnel client waiting, with `relay authenticated` logged again and again. The evidence sits near the start of that wait, within about its first minute, so read the log with no `--since` filter. Helm users should check pod state too, because a pod at `2/2` under `READY` may carry an old entry that requires nothing. The text to search for is `relay reports this tunnel at capacity`.